**What runs when Claude calls your tool**

Once Claude calls a custom tool in a Claude Agent SDK application, some code of yours has to take the validated arguments, do the work asynchronously, and send back an object containing a `content` array. It may also add `structuredContent` for machine-readable data or `isError` for a failure, but only `content` is mandatory. This async function is the tool's handler; in Python it sits under the `@tool` decorator.

```python
from typing import Any
from claude_agent_sdk import tool

@tool("double", "Double a number", {"value": float})
async def double(args: dict[str, Any]) -> dict[str, Any]:
    return {"content": [{"type": "text", "text": str(args["value"] * 2)}]}
```